**Why allowed domains apply to www and docs anthropic.com requests in Claude Code on the web**

An environment's allowed domains started governing tool requests to anthropic.com hosts outside the API on August 21, 2026. A Bash command fetching something from the www or docs host, for example, became subject to that list, as did requests from other tools. The reason was a routing change in version 2.1.239 of Claude Code on the web, which sent such traffic through the session's network proxy.